The contract-review gotchas file in Anthropic's Small Business plugin states that, for small and medium businesses, the absence of standard protections is often more dangerous than an unfavorable clause. It names three such protections: a liability cap, a change order process and a consequential damages waiver. The file's explanation is that the default legal position fills the gap where a protection is absent, and it usually does so in the counterparty's favor.